Citations with a higher risk of fabrication should be checked first, and a reviewer can spot them by the word `verify`: `[web search — verify]` marks one found through web search, and `[model knowledge — verify]` marks one recalled from training data. A citation the user supplied shows `[user provided]`, while one pulled through a legal research connector shows `[Westlaw]`, `[CourtListener]` or the MCP tool name. Removing or merging these tags is prohibited. The scheme covers every citation and comes from the wage-hour-qa skill in the employment-legal plugin of Anthropic's anthropics/claude-for-legal repository.